An irrigation planner for orchards shrinks long conversations with its own function, which replaces old messages with a bullet list of field sizes and water limits. Recent turns stay, along with Claude's reasoning about pump schedules, and the grower wants that reasoning preserved.

On models with preserved thinking, such as Claude Fable 5.1, a prefix check compares each resent thinking block with the conversation that produced it. The home-made list replaced the messages that the thinking came after, so the kept thinking fails. This happens wherever the check runs, even in an app that never uses on-demand compaction.

The check accepts the swap when the API wrote the summary. The planner should request one through Claude API compaction (beta, header `compact-2026-09-04`) with `compaction={"type": "summarize"}`, send kept turns unchanged directly after the returned block, and leave `system` and `tools` alone.